**Weird one: Claude was posting to our internal service just fine, then I added an "allow" for that host to the Claude Tag bundle and the POSTs stopped. How does allowing something break it?**

An allow domain entry can take access away. When the Slack channel's environment already allows the host, the entry limits Claude to the entry's own methods and paths. An allow entry's default methods are `GET`, `HEAD` and `OPTIONS`, so by default it stops `POST` requests.

With the Claude Tag API (in beta, for organizations on a Claude Enterprise plan), you can update the entry with `POST /bundles/{bundle_id}/domains/{id}` so that `methods` in `match` lists every method that Claude needs. You can also remove the entry with `DELETE /bundles/{bundle_id}/domains/{id}`.